The playbook of the Legal plugin for Claude is configured in a local settings file. It defines three things for the organization: standard positions, acceptable ranges and escalation triggers. The plugin's automated work is configurable to this playbook, and the `/review-contract` command reviews contracts clause by clause against the configured negotiation playbook.